**In the Compliance API's Security posture schema, which `comments_status` values are worth a retry? I've only ever seen `not_enabled` and `not_permitted`.**

Those two are what the endpoint returns, since it serves no attestation comments. The schema defines three more, and they differ on retrying:

- `requires_organization_key`: the key was not created in the organization, as with a parent-organization key. Every `comment` is `null`, and retrying does not help.
- `unavailable`: comments could not be read for this response. A later request might succeed, but some causes last until the customer acts.
- `available`: comments were read, so a `null` comment means that there is none or that it was saved moments ago.

More values can be added. Treat one that you don't recognize as `unavailable`.